One rules file serves both GitHub and Claude Code. The house rules a team writes in `.claude/skills/steward/SKILL.md` for PR Steward, Claude's agent for GitHub pull requests, are also read by two Claude Code commands. While a watch is running, the copy that Claude follows is the one in your checkout. The two commands that share the file are `/ship` and `/steward`.